Museum audio-guide scripts have to meet a checklist: a fixed length range, the artist named early, no unexplained jargon. A developer at an exhibition-software firm wrote a wrapper that scores each draft, pastes the failures into a new message and tries again. The wrapper now has more bugs than the agent.

Claude Managed Agents (beta) offers this pattern as an outcome, which is an iterate loop graded against a rubric. The checklist serves as the rubric. The client defines the outcome by sending a `user.define_outcome` event to the session, and a grader evaluates the agent's work as it iterates.

Progress is visible on the session's event stream, where `span.outcome_evaluation_*` events report the evaluation. The firm's dashboard can listen for those events instead of running its own scorer. SDK calls under `client.beta.sessions.*` carry the `managed-agents-2026-04-01` beta header automatically.